**Worked example: deriving a bid's readiness**

The supplier-quote-request skill in the Claude for Manufacturing plugin gives each supplier bid one of two statuses, *ready for buyer review* or *provisional*. Readiness is not an item to tick off. It is derived from four prerequisites, which the skill has Claude judge one at a time for each bid, with evidence for each.

Suppose a bid from a supplier named Valley is checked as follows.

| Prerequisite | What must hold | Valley's bid |
|---|---|---|
| Cost comparable | Priced per unit at the quantity break, currency stated, tooling and minimum order quantity (MOQ) known or flagged | Holds |
| Supplier approved | Approved for this process, or requalification named | Holds |
| Delivery evidenced | A lead time that meets the first article date | Holds |
| Technical and quality terms accepted | Every mandated clause and the spec accepted as written | Silent on the change notification clause |

Silence is neither acceptance nor refusal, so the clause is treated as *not stated*. Three prerequisites out of four are not enough, because a bid is ready only when all four hold. The result names what is open: *"Valley: provisional, change notification clause not stated"*.

Consider a variation in which Valley answers the clause but takes exception to it. The bid stays provisional in that case too, since an exception remains open until the buyer accepts it.

In a second variation Valley accepts every mandated clause and the spec as written. All four prerequisites now hold, and the bid becomes *ready for buyer review*. It has still not been approved. The skill treats the buyer's approval as a fifth thing, which is recorded only when the buyer gives it and is never counted as a prerequisite for itself.